**Q: Our total on Anthropic's retail AI readiness assessment was only 12. I assume the advice is to run several small pilots right away so we can catch up?**

That assumption is mistaken. Anthropic's Enterprise AI Transformation Guide for Retail places totals of 8-15 points in its lowest band, called Building Readiness, and the recommendation there is a single controlled pilot, not several. Two things come before that pilot: securing executive sponsorship and unifying customer data. The guide's suggestion of 2-3 strategic pilots applies to the next band up, Moderate Readiness, which covers 16-31 points on the eight-dimension matrix.